A release coordinator keeps a spreadsheet in which teammates are supposed to note every change to when the automatic code scans run. Half the edits never get written down, so the sheet no longer matches reality.

Claude Code Security already logs these changes, and the Compliance API returns them from `GET /v1/compliance/activities`. When a recurring scan schedule is set or replaced for a project, the feed records `claude_code_security_scan_schedule_updated`. When a project's recurring schedule is deleted, it records `claude_code_security_scan_schedule_deleted`.

```http
GET /v1/compliance/activities?activity_types[]=claude_code_security_scan_schedule_updated&activity_types[]=claude_code_security_scan_schedule_deleted
```

Setting a first schedule and swapping in a new one both fall under the `updated` type. A user pausing or unpausing scheduled scanning is different: that is recorded as `claude_code_security_scan_project_updated`, so the coordinator adds that value if pauses belong in the timeline too.